**Checklist for a pod that reaches the Claude API through SPIRE**

The aim is for the application container to find a current SPIRE-issued JWT-SVID in a file that is never written to the node's disk. The pod needs the following:

- An `emptyDir` volume with `medium: Memory`, mounted in two containers at `/var/run/secrets/anthropic.com`.
- `ANTHROPIC_IDENTITY_TOKEN_FILE=/var/run/secrets/anthropic.com/token` set on the application container.
- The SPIRE Agent socket, mounted from the host into the second container.

That second container is the sidecar that fetches and refreshes the token, and it runs spiffe-helper.